**Marketplace rules applied across plugin operations**

Installing a plugin, updating it, refreshing and autoupdating all became subject to managed-settings marketplace rules in Claude Code 2.1.117. Automatic updates are therefore covered along with the install, update and refresh paths. The two managed settings that the release began enforcing on these four operations are `strictKnownMarketplaces` and `blockedMarketplaces`.